**One teammate clicks, the other types**

Two people maintain a knitting-pattern marketplace that will use Claude to tag uploads by difficulty. One avoids the terminal, the other avoids the browser, and both want to know how to prepare their Google Cloud project.

Claude Models on Google Cloud (Anthropic managed) needs two services enabled, and there are three routes. In the browser, use either the Claude page in the Google Cloud console or **APIs & Services**. In the terminal, run this with the real project ID in place of `my-project-id`:

```bash
gcloud services enable claude.googleapis.com \
  anthropic-managed-claude.cloudpartnerservices.goog \
  --project=my-project-id
```

The command may report that it can't find `anthropic-managed-claude.cloudpartnerservices.goog`. In that case, run it as the account that completed the Marketplace purchase, or contact your Anthropic account representative.